A bookkeeper sees a single product in a QuickBooks report with its share of sales shown as one hundred percent. He wonders whether his client really sells only one thing.

The QuickBooks report traps file in Anthropic's Small Business plugin works through such a case in Trap 5. On its example ledger, `qbo_accounting_get_sales_by_product_summary` returned one product, Wholesale Coffee, at USD 36,587.65. The profit-and-loss report (P&L) for the same quarter showed USD 971,794.04 of income, so the product report covered 3.8% of the business. Nothing in the payload flagged the shortfall.

The `% of Sales` field read `100.0%` because it measures a share of the rows returned, not a share of the company. The bookkeeper should read that figure as "all of the revenue in this report" and check the P&L to learn how much revenue the report left out.